Every morning Elena, a front-end developer, types the same startup flag to get her preferred model, and she would like to write the choice down once.

Claude Code's settings file takes a top-level `model` field that configures the model permanently. Its value is a model alias, such as `opus`, or a model name. It sits beside other keys such as `permissions`, not inside them:

```json
{
    "permissions": {
        "allow": ["Bash(npm run lint)"]
    },
    "model": "opus"
}
```

With this file, her sessions start on Opus unless something of higher priority says otherwise. `/model` during a session, `claude --model` at startup and the `ANTHROPIC_MODEL` environment variable all rank above the settings field. She should check the spelling, because Claude Code doesn't reject a mistyped `model` value up front: the session starts, and the first request produces "There's an issue with the selected model".